The AWS IAM action `UpdateVault` (prefix `aws-external-anthropic`) authorizes each write to an individual vault credential on Claude Platform on AWS:

| Operation | Route |
| --- | --- |
| Create | `POST /v1/vaults/{id}/credentials` |
| Update | `POST /v1/vaults/{id}/credentials/{id}` |
| Archive | `POST /v1/vaults/{id}/credentials/{id}/archive` |
| Delete | `DELETE /v1/vaults/{id}/credentials/{id}` |

Since none of these map to a create, delete or archive action, a policy denying `aws-external-anthropic:Create*`, `Delete*` or `Archive*` still permits creating, deleting and archiving credentials.